Checkout latency on Rafael's e-commerce site drifted well above its usual level. An alert fired, someone filed a ticket, and the ticket sat in a backlog with no link to the team's planning. As engineering lead, Rafael wants production signals to lead directly to new planned work.

The AI-native SDLC playbook, a Claude Academy course about integrating Claude across the software development lifecycle (SDLC), closes that loop. When a production metric leaves its normal range, it becomes a new intent.md file that restarts planning. An intent.md is a short version-controlled file stating what is wanted, why, and under which constraints, and it becomes a requirements and design spec in one working session with Claude. Rafael's latency drift would therefore enter the lifecycle the same way as other planned work. The course assumes his organization already uses Claude Code.